Screening Indonesian stocks, checking their price seasonality and viewing technical indicator charts can all be done through Claude when it is connected to data from the Indonesia Stock Exchange (IDX, also called BEI). The stock screener, the seasonality data and the indicator charts come from the Invezgo connector, which users add from the Claude marketplace.